**How do I extract fields from a document with Claude and get a citation for each value?**

*I want structured data where every value points back to its passage. Structured outputs seemed like the obvious tool, but is there another way?*

Structured outputs can't be used together with citations in the Claude API, so take a different route: enable citations on the `document` block, prompt for one line per field, and build the structure yourself. For a plain text document reading "The grass is green. The sky is blue.", send this as the question:

```text
Extract these fields from the document: grass_color, sky_color.
Answer with one line per field in the form "field: value", and cite the document for each line. After the colon, write only the value, with no explanation or quotation.
```

Your code then parses the lines into names, values and attached citations.